**Read the limitations first, because you can't detach the key**

Some features turn off, and the attachment is permanent, when you encrypt an Enterprise Frontier Safeguards workspace's data with a key that you control. Review the limitations before saving. If you go ahead with this option in the beta on Claude Platform, begin in your own key management service, where you create the key. Next, register it with Anthropic under **Encryption keys** in the Claude Console, and finally pick it under the workspace's **Encryption key** setting. A key used this way is called a customer-managed key.